**Before we commit to a vendor: how many platforms actually carry Managed Agents memory stores today?**

Four, and the status is beta on each of them:

- The Claude API.
- Amazon Bedrock, where the agent uses service-run memory tools instead of a directory mounted in the sandbox, and setup follows AWS's documentation.
- Claude Platform on AWS, where sessions on self-hosted environments can't attach a store.
- Claude Models on Google Cloud (Anthropic managed), where sessions on self-hosted environments aren't supported either.

A memory store lets a Managed Agents agent carry user preferences, project conventions and similar context from one session into the next. All four platforms offer it for all models. The beta header differs: Amazon Bedrock takes `managed-agents-2026-04-01` on memory store requests, and the remaining three take `agent-memory-2026-07-22`.